# Study plan: learn dynamic workflows from two working examples

This plan covers dynamic workflows in Claude Managed Agents (beta), where an agent writes a program that runs many agents. It assumes a platform with the `multiagent_20261001` type, which excludes Amazon Bedrock.

**Sitting 1: pick an example.** Both write to a memory store. In the GitHub quickstart "Knowledge wiki with a dynamic workflow", the input is source documents and the result is a wiki. In the Claude Cookbook recipe "Dreaming with a dynamic workflow", the input is past session transcripts, which a run distills.

**Sitting 2: learn the trigger.** Do not expect a start-run call, since none exists. Work is described in a `user.message`, and the agent determines if and when to begin a run. Wording in the message or the system prompt is how a developer influences that. Study how this contract-review prompt names both the large case and the small one, then draft an equivalent for your own domain:

```text
You review contracts. When you're asked to review more than a few contracts, start a workflow run that reads them in parallel and combines the findings. Review one or two contracts yourself, without a run.
```

**Sitting 3: follow a run.** The server executes the workflow in the background as a workflow run, so the agent ending its turn does not mean the work is finished. Watch the session's event stream for run events. Then list the session threads, where the run's agents work, and read or stream one of them.

**Self-check.**

- Can a permission policy require approval before a run begins? No. Policies apply to tools called by the run's agents.
- Must the agent sit idle during a run? No. It can keep working.